During storm season, a surf forecasting app sees more of its live lookups come back with the error code `too_many_requests`. One engineer proposes a load test that ramps up traffic until failures begin, just to learn where the ceiling sits.

No experiment is required. That code from Claude's web search tool means a rate limit was exceeded, and each organization can read its web search rate limit on the Rate limits page of the Claude Console, at https://platform.claude.com/spending/rate-limits. The same page is the starting point for asking for more: a higher limit is requested by contacting sales from there.

For monitoring, note that the Claude API reports this failure inside a 200 response, as a `web_search_tool_result_error` object in the `content` of the `web_search_tool_result` block, so HTTP status codes alone won't reveal it.